**Q: I'm brand new to the Anthropic Python SDK. How do I tell that Claude finished normally, and then print what it said?**

Check whether the response's `stop_reason` equals `"end_turn"`. The `stop_reason` field reports why generation stopped, and `end_turn` is its most common value in the Messages API. It means Claude completed the response naturally, so you can use it. The text lives in `response.content`, a list of blocks, so loop over it and read `block.text` from blocks whose type is `"text"`:

```python
client = anthropic.Anthropic()

response = client.messages.create(
    model="claude-opus-5-6",
    max_tokens=1024,
    messages=[{"role": "user", "content": "Hello!"}],
)
if response.stop_reason == "end_turn":
    for block in response.content:
        if block.type == "text":
            print(block.text)
```

One exception applies if you use async tools: a tool call can still be running when Claude ends its turn.